Claude Fable 5.2 was tested with an edited conversation history on the Claude API on 2026-11-25, to see how its prefix check (the test that content before a thinking block is unchanged) reacted to each `prefix_mismatch_behavior` setting. The `"error"` value returned a 400. Omitting the field also returned a 400, both with the beta header and without it. The `"drop_block"` value led to a drop with reason `prefix_binding_mismatch`.